**Q: I figured deleting a row in Claude Code's agent view only tidies up the list and leaves my files alone. Right?**

That assumption can cost you work. Deleting a session in agent view (the research-preview screen opened with `claude agents`) also removes the git worktree that Claude created for that session. If the session edited files in its own worktree, commit those changes before you delete it.

The removal isn't universal, though. Some worktree directories stay on disk after deletion, which is how `.claude/worktrees/` can fill up. You can list leftover entries with `git worktree list` in the project directory and remove each one with `git worktree remove <path>`; directories that git no longer recognizes need manual removal.